Before reading a drafted brief section, the reviewing attorney gets a cover note that stays out of the brief itself. Under a role-dependent work-product header, it explains how the draft supports the case theory, lists the authorities relied on (all of which still need Shepardizing), counts the record cites flagged for verification, raises open questions for the partner, and compares length with the house norm. These "Drafting Notes" precede the house-style draft and its inline markers in the output of Anthropic's brief-section-drafter skill, found in the claude-for-legal litigation-legal plugin.